An architecture studio on Azure is scoping an assistant that reads PDF building specifications, reuses a long style brief on every call, queries a materials database and reasons carefully about conflicts. The lead developer worries that reaching Claude through Microsoft's cloud would mean a reduced feature set, and makes a checklist.

Claude in Microsoft Foundry launched on November 18, 2025 with the full Messages API. At launch it included:

- PDF support and the Files API, for the specifications
- prompt caching in both 5-minute and 1-hour durations, for the repeated brief
- tool use, for the materials lookups
- extended thinking, for working through conflicts
- Agent Skills, which are folders of instructions, scripts and resources that Claude loads dynamically

Every item on the studio's checklist appeared in that launch list, so the assistant could be designed for Foundry from the start.